A C# desktop tool for school timetable planning reads its Claude settings from a config file that a colleague filled in by hand. The first request to Claude in Microsoft Foundry returns `Invalid model parameter`. Opening the file, the developer sees a descriptive label, "Sonnet for timetables", where an identifier belongs.

The fix for this error is to set the model field to the deployment name. In C# and Go that field is `Model`, and elsewhere it is `model`. A deployment's name matches the model ID by default, for example `claude-sonnet-5-6` for Claude Sonnet 5.6, unless someone chose a custom name when creating it. After correcting the value, the developer should also open the Foundry portal and confirm that the deployment exists and is configured correctly.